`/claim-chart`, in Anthropic's litigation-legal plugin, writes its chart in several formats: markdown, CSV (the values plus a `_sources` companion file), and Excel or Sheets according to the user's preference. Every output carries the work-product header. The skill finishes with a summary readout covering the claim(s), target(s), jurisdiction, phase, element counts by state, the gap list and file paths, along with a reminder that every cell is a lead.